# Code review: a shell retry loop around the Claude API token exchange

The script under review uses Workload Identity Federation, which swaps an identity provider's JWT (the assertion) for a short-lived Anthropic token. `TOKEN_URL` holds the full URL of the `POST /v1/oauth/token` endpoint.

```bash
JWT=$(cat /var/run/secrets/anthropic.com/token)
for i in 1 2 3; do
  curl -s -X POST "$TOKEN_URL" -H "Content-Type: application/json" -d "{
    \"grant_type\": \"urn:ietf:params:oauth:grant-type:jwt-bearer\",
    \"assertion\": \"$JWT\",
    \"federation_rule_id\": \"$ANTHROPIC_FEDERATION_RULE_ID\",
    \"organization_id\": \"$ANTHROPIC_ORGANIZATION_ID\"
  }" | grep -q access_token && break
done
```

**Comment 1: the loop replays one assertion.** `JWT` is read once and sent up to three times. If the token has a `jti` claim, Anthropic allows only one exchange of it, and a resend after that exchange is denied with the history reason `jti_reused`. Moving `cat` inside the loop is not enough when the file still holds an unrotated token. Each exchange needs a freshly minted assertion.

**Comment 2: logging the body will not explain a denial.** The author proposed printing the response to decide when to retry. A denied assertion always produces `401` `authentication_error` with `Authentication failed`, deliberately, and the real reason goes to the authentication history.

**Comment 3: point operators to the Console.** The failure message should link to https://platform.claude.com/keys/workload-identity?tab=history, which shows the evaluated issuer and rule, the inspected claims, and the failing validation step for recent attempts.

**Comment 4: retries do not repair clock drift.** Anthropic needs `exp` in the future and `nbf` and `iat` in the past, with 30 seconds of skew allowed. A drifted clock on the workload host gets an otherwise valid token rejected, so check the clock.